# Questions and answers: what the Anthropic SDK traces with OpenTelemetry

**Which activities produce a span?**
Two kinds do. With OpenTelemetry, the Anthropic SDK can emit one span per request that it sends and one span per tool use that its tool runner runs. A span is the unit of traced work that an observability platform displays.

**Do these spans show up separately from my application's traces?**
They appear nested in your own traces, so you view a Claude request in your observability platform inside the trace of the application work around it.

**Who delivers the spans to my observability platform?**
Your application does. The SDK emits the spans inside your application, and the OpenTelemetry exporter that your application uses sends them on.

**Is the feature in beta?**
No. It is stable on all of these platforms:

- Claude API
- Amazon Bedrock
- Amazon Bedrock (bedrock-runtime)
- Claude Platform on AWS
- Claude Models on Google Cloud (Anthropic managed)
- Claude Models on Google Cloud (Google managed)
- Microsoft Foundry

**Which models are supported?**

- Fable: `claude-fable-5-2`, `claude-fable-5-1`, `claude-fable-5`
- Mythos: `claude-mythos-5-2`, `claude-mythos-5-1`, `claude-mythos-5`, `claude-mythos-preview`
- Opus: `claude-opus-5-6`, `claude-opus-5-5`, `claude-opus-5`, `claude-opus-4-8`, `claude-opus-4-7`, `claude-opus-4-6`, `claude-opus-4-5-20251101`
- Sonnet: `claude-sonnet-5-6`, `claude-sonnet-5-5`, `claude-sonnet-5`, `claude-sonnet-4-6`
- Haiku: `claude-haiku-5-5`, `claude-haiku-4-5-20251001`

**My agent sends three requests and its tool runner runs two tool uses. What can I expect to see?**
Each request can have its own span and so can each tool use, which gives three request spans and two tool use spans.